The MCP & LLM gateway is a Runlayer feature that routes all MCP (Model Context Protocol) traffic and all LLM (large language model) traffic through one gateway. It applies permissions on a per-connector basis, and it provides human approval for tool calls that are potentially destructive. Runlayer, which offers the gateway, is a Claude-powered AI security and enablement platform listed in the Claude Marketplace.